Iwi, community groups and local businesses are the people that one small technology company in Motueka, Te Tauihu, says it builds tools for. That self-description belongs to All Too Human, the company that made the Community Funding NZ plugin, which is listed in the Claude marketplace and lets an AI search New Zealand community grant funders.